**When a UI test job fails, I plan to return `status: "failed"` plus `is_error: true` to be safe, with just a screenshot as the content. Any problem?**

There are two. A `tool_result` block on the Claude API can't carry `status` and `is_error` together, whatever their values, even when they agree. Choose one, since `failed` already means the same as `is_error: true`.

The content is the second problem. A `failed` result follows the same rule as `is_error: true`: its `content` must be text, and it can't be empty. A screenshot doesn't qualify, so describe the failure in words:

```json
{
  "type": "tool_result",
  "tool_use_id": "toolu_01",
  "content": "UI test job failed: the login page timed out.",
  "status": "failed"
}
```